**Sections of the `matter.md` template**

The `matter.md` template in the matter-workspace skill of Anthropic's claude-for-legal product-legal plugin describes one matter, a client engagement, under six headings:

```markdown
## Parties
## Matter type
## Key facts
## Matter-specific overrides
## Related matters
## Notes on confidentiality
```

Parties names the client and counterparty. Matter type carries a one-line rationale. Key facts runs 2–5 sentences on what the matter is about, who the stakeholders are, what's at stake and what makes it different from the default playbook. Related matters lists each slug (a matter's folder name) with one line on why it is related.